**No tool has OneDrive in its name**

Lena, a consultant, keeps client reports in OneDrive for Business and wants Claude to sort them into folders. Every file tool she sees starts with "sharepoint", so she assumes she must move her documents to a SharePoint site first.

She doesn't need to. The file write tools in Claude's Microsoft 365 connector also work in OneDrive, wherever the user already has edit access, because OneDrive for Business stores files in a SharePoint library.

All seven require `Files.ReadWrite.All` and appear when the organization enables write tools: `sharepoint_upload_file` creates a new file, `sharepoint_update_file` replaces an existing file's content, `sharepoint_create_folder` makes a folder, and `sharepoint_rename_item`, `sharepoint_move_item`, `sharepoint_copy_item` and `sharepoint_delete_item` rename, move, copy or delete a file or folder. Deleted items go to the recycle bin.